Returning to a pet-adoption site's matching feature after a year away, a developer opens the Claude Console to try out settings and finds no Workbench. She wants to see how web search behaves and what code would reproduce a run before editing her app.

Workbench became playground on August 18, 2026, and it is at platform.claude.com/playground. Playground supports every Messages API parameter, so any setting her app might send can be tested there. It includes templates that demonstrate API features such as code execution and web search, which gives her a working web search example to start from. For each run, it shows the full SDK request together with the API response, so she can compare both with what her app sends and receives.